**Questions and answers: adding and removing tools mid-run (Anthropic Python SDK tool runner)**

*What is the basic pattern?* Create the runner with `client.beta.messages.tool_runner()` and `betas=["inline-tools-2026-09-15"]`, then react inside the loop as a capability appears or disappears. In this sketch, `calendar` is your own object and `find_free_slots` is a `@beta_tool` function:

```py
for message in runner:
    if calendar.just_connected():
        runner.add_tools(find_free_slots)
    if calendar.just_disconnected():
        runner.remove_tools("find_free_slots")
```

*Does `remove_tools()` need the tool object?* No. It takes either the tools or their names.

*What happens to a call already in the message I'm handling?* Once the tool is removed, that call is answered with the "not found" error result used for unknown tools. Passing the tool to `add_tools()` again restores it.

*How do server tools differ?* The API runs them. You add one as a raw definition such as `{"type": "web_search_20250305", "name": "web_search"}`. The runner never runs it, a call to it gets a "not found" error result plus a warning, and any function tool sharing its name stops running straight away. Removing a server tool does no more than inform the model.

*Is an `mcp_toolset` definition enough by itself?* It isn't. Its server must be in `mcp_servers`, which `add_tools()` doesn't modify.

*Can I attach a computer or browser toolset later?* A runner keeps the runnable toolsets it was created with, so these can be neither added nor removed. `add_tools()` is for function tools and raw definitions, whose full definition reaches the model. It doesn't take a raw definition of one of the runner's toolsets or a tool bearing a toolset's name.